**Design note: a document router on Claude Haiku 5.5**

*Goal.* The service reads incoming documents and passes each to the right downstream model, with low delay and low cost.

*Router model.* We chose Claude Haiku 5.5, which ranks fastest in comparative latency and starts at $0.10 input and $0.50 output per million tokens (MTok). Claude Sonnet 5.6 is rated fast at $2 / $10. Claude Opus 5.6 ($4 / $20) and Claude Fable 5.2 ($8 / $40) are rated moderate. Measured latency will shift with prompt size, output size, and thinking effort.

*Downstream models.* Those three models match the router's 1M token context window and its 128K synchronous output limit. Their adaptive thinking, in which the model decides how much to think, is always on. On the Claude API, the effort parameter that steers it defaults to `high` for Claude Fable 5.2 and `medium` for the others, including Claude Haiku 5.5.

*Sizing.* Claude Haiku 5.5 uses the tokenizer introduced with Claude Opus 4.7. We plan on about 555k words, or 2.5M Unicode characters, per 1M tokens. The older figure of about 750k words applies only to models before that tokenizer.

*Caching the routing instructions.* Prompt caching bills writes and reads separately, with these rates per MTok on Claude Haiku 5.5:

| Operation | Prompts up to 100,000 tokens | Prompts over 100,000 tokens |
| :-- | :-- | :-- |
| 5-minute write | $0.125 | $0.625 |
| 1-hour write | $0.20 | $1 |
| Read | $0.01 | $0.05 |

Each rate is five times higher above the threshold, so router prompts are kept to 100,000 tokens or fewer where possible.